**Triage log: bug or intended behavior in the hillclimb report?**

Five tickets filed against a team's hillclimb `report.html` (Claude API skill, state schema v2, built-in adapter), with their resolutions.

**#1 "Pass rate changes when I click a tag."** Closed as intended. Aggregates are worked out from the example results at render time, so under a tag filter or a split filter the `% (n/N)` describes exactly the rows on screen.

**#2 "New variant's score is grey."** Closed as intended. The score is a `SplitScore` whose `significant` flag is false. That flag is measured against the baseline, and false makes the report grey the score and attach a "within noise" badge.

**#3 "We flagged a variant but it is still in the chart."** Closed as intended. Setting `suspicious.note` adds a WARNING badge and shows the note on hover. Tables and charts keep the variant.

**#4 "`train_score` differs from `summary.json`."** Fixed in our data. The value from `summary.json` was supplied through `variants[].metrics`, but an export step had also written `train_score` into example `scores`. Once a metric exists per row, its per-variant value is ignored. Removing the per-row entries let the fallback apply.

**#5 "Trace writer puts a tool call and its output in one entry."** Fixed in our data. The built-in adapter takes `traces/<id>.json` as a `Turn[]` list as written, so the writer now emits two entries:

```json
{"role": "tool_call", "name": "lookup_order", "content": "{\n  \"id\": 41\n}"},
{"role": "tool_result", "content": "{\n  \"status\": \"shipped\"\n}"}
```